`betas` is an optional argument, of type List of String, on the `anthropic_beta_vaults` data source in the Anthropic Terraform provider. Its values go into the `anthropic-beta` request header. They do not replace what is already there: the data source always sends `managed-agents-2026-04-01`, the provider's own `betas` are sent too, and the strings in this argument are added to both.

```hcl
variable "extra_betas" {
  type = list(string)
}

data "anthropic_beta_vaults" "all" {
  betas = var.extra_betas
}
```